**`compaction_block.content` decides whether history is replaced**

The `content` field of a `compaction` block holds the summary from threshold compaction (Claude API, beta), and it is `None` in Python when no summary was generated. After a paused compaction, swap out the history only when the block exists and has content. Otherwise continue with the full history. Here `preserved_messages` are the recent turns being kept.

```python
if compaction_block is not None and compaction_block.content is not None:
    messages = [{"role": "assistant", "content": [compaction_block]}] + preserved_messages

if compaction_block is not None:
    response = client.beta.messages.create(
        betas=["compact-2026-01-12"],
        model="claude-opus-5-6",
        max_tokens=16000,
        messages=messages,
        context_management={"edits": [{"type": "compact_20260112"}]},
    )
```